**Q: We expose claims as FHIR Claim resources. What access does the fraud-detection skill in anthropics/healthcare ask for, and which fields end up where?**

A: Under the skill's LOAD-CLAIMS guide, Claude asks for the FHIR server's base URL and a bearer token, or accepts an ndjson export instead. An export can be previewed with:

```
head -n 5 *.ndjson | jq '.resourceType, .item[0], .diagnosis[0]'
```

The converter for FHIR is a JavaScript file, `ingest.js`, which maps three parts of the Claim resource into the skill's canonical schema. `Claim.item[]` becomes claim lines, `Claim.diagnosis[]` becomes diagnoses, and `Claim.provider` fills `billing_npi`.